**Can I use the number of turn spans as a turn count?**

*Quick one. Claude Managed Agents, async tools enabled, reading OpenTelemetry traces. Span count equals turn count, yes?*

No. In a Claude Managed Agents session with async tools (Managed Agents is in beta, header `managed-agents-2026-04-01`), a turn span measures one period in the `running` status, which isn't always a whole turn. A turn that goes idle at `requires_action` has more than one turn span. For example, a turn that runs, goes idle at `requires_action`, and then runs again has two periods of `running`, and each period has its own span. A count of turn spans is therefore higher than the count of turns whenever any turn went idle that way.